`Memory | MemoryPrefix` is the result type of ListMemories in Claude Managed Agents (beta). The union means that a listing of a memory store (persistent, workspace-scoped storage) can contain `Memory` items, which are the store's text documents, and `MemoryPrefix` items, which are not documents. Client code has to allow for both kinds. The endpoint is:

```
GET /v1/memory_stores/{memory_store_id}/memories
```

It takes two filters, `path_prefix` and `depth`.